**Q: Is Atlan's Analytics Agent plugin from a checked developer, or could anyone have posted it under that name?**

The developer has been checked. In the Claude marketplace, Atlan's Analytics Agent plugin, which builds an agent that answers data questions, shows the developer tier "Verified". The marketplace defines the tier this way: "Verified plugins come from developers whose identity Anthropic has verified." The label is therefore a statement about who the developer is, and for this plugin the listed maker is Atlan. The tier appears on the listing next to the maker's name and the plugin's categories, Data and Databases.